**We're on ZDR and planning a move to Claude Opus 5.6. I figure we should confirm we can keep ZDR before changing models. Right?**

Right. Anthropic advises customers who have zero data retention (ZDR) to check whether they are eligible to keep it before switching to Claude Opus 5.6. The reason is that Claude Opus 5.6 requires data retention by default, as Anthropic announced in its changelog on Dec 21, 2026, and that holds both directly from Anthropic and through a cloud provider.

Checking first also tells you what to expect on the Claude API. There, a customer who has ZDR but isn't eligible to use it with Claude Opus 5.6 gets an error on requests to the model until retention is turned on.